**Briefing: what a tau2-bench sweep produces**

Anthropic's "Picking the Right Model" workshop ships a Claude Code skill, eval-audit-and-sweep, that runs an evaluation across models and inference parameters to find the best quality per dollar and per second. For Sierra's tau2-bench, its reference file defines three layers of output.

The raw layer is tau2-bench's own `results.json`, written under `data/simulations/<name>/`. Inside is a `simulations` list, and the pass or fail result of each simulation is `reward_info.reward`, where 1.0 marks a pass.

The middle layer is one `sweep_results_<trial>.json` file per trial, a trial being an independent rerun.

The final layer comes from a separate script, `plot.py`, which globs the per-trial files and averages them. Using the encoding defined in section 3 of the skill's `sweep.md`, it emits four files:

- `sweep_tokens.png`
- `sweep_cost.png`
- `sweep_latency.png`
- `sweep_report.html`

These outputs have different jobs. `sweep_report.html` is self-contained: it carries a data table, and the three plots are inlined in it as base64. The skill names it as the deliverable, the file Claude should direct the user to. The three PNG images exist so the plots can be embedded somewhere else. Plotting needs `pip install matplotlib`, since matplotlib is not among tau2's dependencies.